When a company on a Team or Enterprise plan wants organization-wide control over the interactive pages that its members publish from Claude Code sessions, the person who acts is an Owner. Those pages are called artifacts, and an Owner manages them in the claude.ai admin settings. The address is claude.ai/admin-settings/artifacts. People on the Pro, Max, and Ultra plans have no such admin layer, and their artifacts are private to them until shared.